**I assumed the "design philosophy" in Anthropic's canvas-design skill is basically a layout template that Claude fills in. Have I got that right?**

No. The canvas-design skill in anthropics/skills asks Claude to create a visual philosophy and explicitly says it is "not layouts or templates." A design philosophy there is an aesthetic movement, to be interpreted through form, space, color and composition; through images, graphics, shapes and patterns; and with minimal text as a visual accent. The skill offers an analogy for its two steps: the first is like writing a manifesto for an art movement, and the next phase is making the artwork.